A government-contract web agency's developer trims both repository lists to a few dozen entries, adds one client's GitHub organization, and still gets `400` with `repository_limit_exceeded`.

List length isn't the only ceiling in the Claude Tag API (beta, Claude Enterprise organizations only). For a Bundle, the instructions and access attached to Slack channels or workspaces, any update that adds an entry must also respect these:

| Limit | Value |
| --- | --- |
| GitHub organizations and personal accounts with access | 32 |
| Individually named write-access repositories per organization or account | 5,000 |
| Read-only repositories per organization or account | 5,000 |

All three count access that a read doesn't display, such as personal accounts' repositories or disconnected GitHub organizations of former clients. That hidden access survives even when both lists are cleared, so someone has to change it in claude.ai before the developer retries.